A federation profile in the `ant` CLI saves the access token between commands. It is the option to use when several `ant` commands run under workload identity federation, for example against Anthropic's Admin API, in place of federation environment variables such as `ANTHROPIC_FEDERATION_RULE_ID` and `ANTHROPIC_IDENTITY_TOKEN_FILE`. Those variables call for a fresh JWT before each new process when the JWT has a `jti` claim, which by default is accepted once.